What a member of a Claude Enterprise organization can do by default depends on the permission level assigned to that member. There are four such levels: User, Admin, Owner, and Primary Owner. An organization that wants one group to have a feature and another group not to have it uses a separate mechanism on the Enterprise plan, namely custom roles assigned to groups.